**Both bring-your-own-certificate options for a Claude Enterprise MCP tunnel want a dedicated CA. Same reason in each case?**

No, the rule is the same but the risks differ.

Under **Your own CA**, the CA key goes into the deployment. Anyone who can read the namespace's Secrets (Kubernetes) or `data/` (Docker Compose) can read it. A company CA placed there would have its key exposed to those readers, so keep it out and create a CA for this tunnel only.

Under **Your own server certificate**, the key stays out of the deployment, and the danger lies in issuance. Anyone who holds a connect token for the tunnel can impersonate your proxy (`mcp-proxy`) if they can get a certificate for your tunnel domain from your CA. For that reason, dedicate this CA to the tunnel too.